Can traffic to Claude models deployed on Microsoft Foundry be restricted at the network level? Yes. The control is applied to the Foundry resource that contains those deployments, the same object that carries security and billing configuration. A team that wants this restriction places that resource in a private network, which on Azure means an Azure Virtual Network.